**I run security for several product teams and have to brief leadership regularly. Am I right that Mend AppSec MCP lets me get both team comparisons and exec updates out of Claude?**

Yes, both are covered. According to its Claude marketplace listing, Mend AppSec MCP lets security teams ask Claude to compare risk across applications or teams and to generate executive-ready security updates from their Mend.io data. The listing names three more requests as well: summarizing critical findings, identifying remediation work that is overdue or blocked, and surfacing trends. All five draw on the team's own Mend.io platform data, queried directly through Claude.